A trial might be stopped or paused because of futility, noncompliance, a review of serious, unexpected and related adverse events, action by regulatory or other oversight bodies, or a decision by the principal investigator, sponsor or funder. Protocol authors are asked to list such possible reasons under Section 10.1.2, Study Discontinuation and Closure, of FDA-Clinical-Protocol-Template.md. That file, a suggested format for NIH-funded Phase 2 and 3 trials under an Investigational New Drug or Investigational Device Exemption application, is included in the clinical-trial-protocol skill in the anthropics/healthcare repository on GitHub.